For an operations dashboard written in Go, Tomasz sketches create, edit and remove buttons for the sub-parts of each session. Before wiring them up, he checks which calls actually exist.

The Anthropic Go SDK exposes session threads through the beta service `client.Beta.Sessions.Threads`, and it has three methods. It offers no `New`, `Update` or `Delete`, so his buttons become view, list and archive.

```go
thread, err := client.Beta.Sessions.Threads.Get(ctx, threadID, getParams)
page, err := client.Beta.Sessions.Threads.List(ctx, sessionID, listParams)
archived, err := client.Beta.Sessions.Threads.Archive(ctx, threadID, archiveParams)
```

`Get` takes `anthropic.BetaSessionThreadGetParams` and calls GET /v1/sessions/{session_id}/threads/{thread_id}. `List` takes the session ID with `anthropic.BetaSessionThreadListParams` and calls GET /v1/sessions/{session_id}/threads. `Archive` takes `anthropic.BetaSessionThreadArchiveParams` and sends POST /v1/sessions/{session_id}/threads/{thread_id}/archive. Both `Get` and `Archive` return `*anthropic.BetaManagedAgentsSessionThread`, while `List` returns `*pagination.PageCursor[anthropic.BetaManagedAgentsSessionThread]`.